`read:org_audit` is a read-only audit scope that covers every read endpoint of the Claude Compliance API. When a read endpoint rejects a key with a 403 `permission_error` for insufficient scope, the message's `Needed one of:` list includes `read:org_audit` next to the endpoint's own scope. The Activity Feed, for example, answers as follows:

```text
Missing required scopes. Got: ['read:compliance_user_data'] Needed one of: ['read:compliance_activities', 'read:org_audit']
```